**We switched off Anthropic Human Review for a workspace on Anthropic's storage but haven't set up our own encryption key yet. Is Access Transparency out of reach until we do?**

It isn't. Enterprise Data Controls on Claude Platform offers two options for Anthropic-managed storage: a customer-managed key, which you hold in your own key management service, and turning off Anthropic Human Review. Each of them, on its own, can turn on Access Transparency.

Having review off is therefore already enough to be able to turn it on, and the reverse also holds: an organization that set up a customer-managed key but left review on could do the same. Enterprise Data Controls comes with accepting the terms that also grant Enterprise Frontier Safeguards (EFS), which is in beta.